Rashid, an Owner at a game studio on Claude Enterprise, was tidying organization settings and switched off a toggle he assumed placed limits on who could get help. He expected that removing it would open Anthropic's human team to the whole studio. Now nobody can reach a person, including him.

The toggle was Support contacts, and turning it off has the opposite effect. With Support contacts off, no one in the organization is routed to a human at Anthropic, and all users receive AI support only. That is the right choice for an organization that deliberately wants to stop routing anyone to human support. Rashid wants some people to have it, so he should turn the Support contacts toggle back on, select the groups whose members should receive human support, and save.